An online bookstore builds themed reading lists and already has a Java class, `BookList`, describing the shape it wants back. The developer streams the response, then gathers the raw text and parses it into that class with hand-written code.

When a request uses structured output, meaning a reply that follows a defined shape, the Anthropic Java SDK makes that step unnecessary. `MessageAccumulator` assembles streaming events into the final message, and passing it a class gives the typed message.

```java
MessageAccumulator accumulator = MessageAccumulator.create();
try (StreamResponse<RawMessageStreamEvent> streamResponse = client.messages().createStreaming(params)) {
    streamResponse.stream().forEach(accumulator::accumulate);
}
var typedMessage = accumulator.message(BookList.class);
```

Here `params` is the structured output request. The no-argument `accumulator.message()` returns a plain `Message`, while `accumulator.message(BookList.class)` returns the typed version. The example consumes every event before asking the accumulator for its result.